An updater that watches only commits cannot notice that the law has changed, because files that never change always appear up to date. A legal skill left alone for two years may therefore still distribute a regulation that has been retired. The damage comes at the moment of use, when someone runs the skill and trusts the outdated text, long after any install-time warning has slipped from memory. This reasoning is why the legal-builder-hub plugin in Anthropic's claude-for-legal repository asks authors to add freshness fields to `SKILL.md`.